The Messages API runtimes of anthropics/commerce-agents keep the stored conversation append-only on the Claude 5.5 models and never trim it. As a result, a shopping or merchant session on a model such as `claude-sonnet-5-5` runs on that model's context window. When a turn reaches the window, it ends with a notice to start a new conversation. The API refuses a conversation longer than that.